**Handing encryption key management to a colleague**

*Hey folks, a coworker is taking over our organization's encryption key registrations on Claude Models on Google Cloud (Anthropic managed). What should I grant, and where will I see their activity?*

Among the predefined IAM roles, the one to grant on the Google Cloud project is `roles/claude.admin`. Key registrations are managed through five permissions: `externalKeys.create`, `externalKeys.get`, `externalKeys.list`, `externalKeys.update` and `externalKeys.delete`. Neither `roles/claude.user` nor `roles/claude.viewer` includes any of them.

Their calls appear in Admin Activity audit logs. That holds for all five routes under `/v1/organizations/external_keys`, including the two `GET` routes. Most other routes on the service use the Data Access log type, so key routes are an exception.